The unsupported list for Claude API structured outputs (JSON outputs and strict tool use, which hold output to a JSON schema) includes these schema features:

- Recursive schemas
- Numerical constraints: `minimum`, `maximum`, `multipleOf`
- String constraints: `minLength`, `maxLength`
- Complex array constraints

For Pydantic models and Zod schemas, the Python and TypeScript SDKs remove unsupported constraints from what they send and validate them client-side. A raw schema in `output_config` gets no such handling and is sent unchanged.